Lucia is building a Model Context Protocol (MCP) server for a hiking guide company, with one tool for alerts and one for forecasts. Both merely look things up at the National Weather Service, and she does not want to state that twice in slightly different ways.

The official weather server example for the TypeScript MCP SDK defines one set of annotations, which are hints for the host application about how a tool behaves, and reuses it. Because `get_alerts` and `get_forecast` both only read data from an outside service, they share these four values:

```typescript
const weatherToolAnnotations = {
  readOnlyHint: true,
  destructiveHint: false,
  idempotentHint: true,
  openWorldHint: true,
};
```

Lucia then adds `annotations: weatherToolAnnotations` to the config object in each `server.registerTool()` call. Only `destructiveHint` is `false`. The values guarantee nothing on their own, and a host should rely on them only for servers it trusts.